The `/oc-status` skill produces drafts and never sends them. Part of the litigation-legal plugin in Anthropic's claude-for-legal repository, it prepares status-request emails to outside counsel as markdown files, plus Gmail drafts when the Gmail MCP server is authenticated. Sending the emails is first on its list of things it does not do, which states: "Drafts only. Counsel reviews and sends."